**I've used enough sales tools that make me re-enter my pitch over and over. Is the Common Room plugin going to keep asking what my company sells?**

It isn't meant to. The Common Room plugin's my-company-context.md reference tells Claude to check whether you have already described your product, ideal customer profile (ICP) or value proposition in the current conversation. Claude should ask you directly only if company context isn't available from Common Room's `Me` object, a Common Room lookup of your company, web search or the session. Even then, the instruction is to ask once per session, with this question: "To tailor my recommendations, can you briefly describe what your company does and who your ideal customers are?"